# Design note: packaging a Java service that uses the Anthropic Java SDK

**Context.** A service calls Claude through the Anthropic Java SDK and its Google Cloud module. The team is weighing three ways to ship it.

**Option A: classpath.** Version 2.63.0 (2026-09-15) carried a breaking-change notice, yet its migration note said that nothing changes for classpath users, Java 8 included. This option needs no packaging work.

**Option B: Java modules.** That same release began publishing the jars as JPMS (Java Platform Module System) modules, using a multi-release `module-info`. The platform backend modules received module descriptors too. The reassurance in the migration note covers only the classpath, so a modular build should be tested separately.

**Option C: native image.** GraalVM native image support reached the client in 3.1.0 (2026-10-21). Moving there from a 2.x version means passing through 3.0.0, released the same day, whose support for API version `2026-10-21` was marked as breaking.

**Changes picked up on the way to 3.1.0.**

- Version 2.70.0 (2026-10-08) gave the structured output classes getters and builders.
- Version 2.71.0 (2026-10-09) added `options()` for reading a client's configured options, and its single-argument factories began accepting nested union values.
- Version 2.74.0 (2026-10-20) switched the Google Cloud module to the v1 endpoints and added the organization endpoint. The client also started yielding server-sent events with unrecognized event names, so stream consumers should tolerate names that they do not handle.

**Decision.** Stay on the classpath for now, upgrade to 2.74.0 and verify the Google Cloud calls, then schedule the 3.x move and the native image build as one separately tested step.